`POST /v1/organizations/users/{user_id}/sign_out` is the beta Admin API endpoint that signs a Claude Enterprise member out everywhere without removing them, and it is used when a device is lost or stolen. The `id` comes from looking the member up by email. That match tolerates variants of the same address, so confirm the response shows the right person before sending the request. Create a key with the `write:members` and `read:members` scopes ahead of time, before the workflow is needed.